**When a conversation outlives the process that started it**

A chat that continues after a restart, across a deploy, or from a saved record may reach Claude with a `system` prompt, `tools` array or `messages` array that differs from what was sent before. Models with preserved thinking, Claude Fable 5.2 among them, check replayed `thinking` blocks against exactly those parts. A migration to keep that reasoning valid therefore examines restarts, deploys and any code that re-reads a stored conversation and re-renders it, the paths known as persistence and resume.